**Will an interrupt at the budget cap end my workflow runs?**

*Claude Managed Agents, multiagent session with a dynamic workflow run open. The budget cap hit. If I interrupt now, do the runs end? And which events track them?*

No run ends. By the time the session is at its cap, the budget has already paused the open runs, and a `user.interrupt` sent at that point does not end any of them.

Two events let you follow each affected run. When the budget pauses a run, that run gets `workflow_run.status_idle`. When it resumes, it gets `workflow_run.status_running`. Resuming comes from updating the session's budget, either to a value above the consumed list cost or by removing it, after which the paused work restarts automatically.